Five pages, or roughly 2,000 words rendered, is the limit for the teacher's plan in a differentiated science lesson. Its organization follows whatever phases the original lesson has and adds none of its own; one example sequence runs Launch Phenomenon, Investigation, Sensemaking Discussion, Explanation Task, Synthesis and Exit Ticket. The science reference of the `k12-lesson-differentiation` skill, in anthropics/k12-teacher-skills, calls this document the integrated lesson plan and identifies it as `id: teacher_plan`.